Claude's PDF support sets two size limits per request. The maximum request size is 128 MB on the first-party Claude API, and this figure varies by platform. The maximum page count is 600, which drops to 100 when the request's context window is under 1M tokens. Each limit is measured over the whole request payload, so any other content sent together with the PDFs counts toward it.